No timeout is measured for a slow tool call left open with Claude, no connection is held while the wait lasts, and no list of running calls comes back from the API. A call's state lives solely in the conversation that your application sends, and the Messages API reads it from there. An application therefore keeps its own record of open calls when it uses async tools, available on select models such as Claude Opus 4.8.